Priya, an accountant at a logistics firm, opens Excel and finds that the new Claude add-in wants her to sign in. She has no personal Claude account, and a colleague has told her that the company runs Claude through its own cloud setup.

She doesn't need an account. Claude for Microsoft 365, the Claude add-in for Excel, PowerPoint, Word, and Outlook, can connect through an organization's own platform. Priya launches the add-in, selects "Cloud provider or gateway" on the sign-in screen, and then picks one of four connections: Gateway, Vertex, Bedrock, or Azure. Gateway means an LLM gateway that the company runs. The other three go directly to Google Cloud Vertex AI, Amazon Bedrock, or Microsoft Foundry. Because Priya isn't sure which one her company uses, she asks her IT team for the connection details.